# Briefing for security leaders: Anthropic's case for starting seven projects now

**What it is.** On December 18, 2026, Anthropic published "Seven security projects for defenders to start now," by its Cybersecurity Lead, Michael Moore. The piece covers longer-term work that takes time and budget, much of which needs buy-in from teams beyond security.

**The projects.** They are observability, an estate map, resilience, patching, security review, incident response, and post-quantum cryptography (PQC).

**The argument on timing.** Moore acknowledges that all seven will take time and treats this as the reason not to wait. His recommendation is that every project get a named owner, its own budget line, and a metric that the team tracks.

**Making the funding case.** Teams should measure their current position on those metrics, Moore says, "even if you won't like the numbers," and take the results to leadership and the board. He reasons that the most useful evidence in a budget request is usually the organization's own baseline.

**Anthropic's outlook.** The company said it remained optimistic that AI will favor defense in the long run. It tied the amount of help that AI agents can give to two conditions: the data the agents can reach, and how safely the organization can ship changes. The seven projects aim to improve both.

**Giving feedback.** Anthropic asked defenders to tell it what they have tried in their organizations, what has and hasn't worked, and where they still need support. The two channels are the organization's account team and the address cyber-defenders@anthropic.com.